After a week of speeding up a real-estate listing generator on the Claude API, a developer has a folder of timing tables and scattered notes. Her team wants one document that they can decide from.

Anything with tables belongs in a report file. A Claude API latency optimization report follows a fixed section order, and the rest stays flexible:

1. **Today's speed**, taken from logs, or marked "not measured yet". A timed run measures it beside each change.
2. **Results**.
3. **What was assumed**.
4. **Where the time goes**.
5. **What was tried**: the options looked at and what happened with each.
6. **What's left, and the next step**.

Her application kept no timing logs, so she writes "not measured yet" in the first section. The before-and-after figures under results come from runs that timed the current setup alongside each change.